**Tracking time left and start errors for Zoom breakout rooms**

Seconds remaining on a breakout room timer, and errors raised when starting rooms, both reach an admin's app as events in the Zoom Windows Meeting SDK. The time arrives through `onBOEndTimerUpdated(int remaining, bool isTimesUpNotice)`, and a start error arrives through `onStartBOError(BOControllerError errCode)`. The Zoom plugin example (anthropics/knowledge-work-plugins) overrides these two methods in the same class that handles help requests, a listener derived from `IBOAdminEvent`.

```cpp
class BOAdminEventListener : public IBOAdminEvent {
public:
    void onBOEndTimerUpdated(int remaining, bool isTimesUpNotice) override {
        std::cout << "[BO] Timer: " << remaining << " seconds remaining" << std::endl;
    }
    void onStartBOError(BOControllerError errCode) override {
        std::cerr << "[BO] Start error: " << errCode << std::endl;
    }
};
```